**Questions and answers: why is a progress or task field missing in the TypeScript Agent SDK?**

*Which release adds `heartbeat` to `tool_progress` messages?* Agent SDK v0.3.214. Claude Code emits a heartbeat every 30 seconds during a tool call in the main conversation, carrying the tool name and elapsed seconds so that slow work can be told apart from a stall. Calls inside a subagent never produce one, and foreground Agent tool calls produced none before Claude Code v2.1.257.

*When do `subagent_type` and `subagent_retry` appear?* Both need v0.3.214 or later and belong to non-heartbeat `tool_progress` messages for the Agent tool. The first names the subagent type, such as `general-purpose`. The second shows up only while the subagent waits out an API error backoff, once per retry attempt, with `agent_id`, `attempt`, `max_retries`, `retry_delay_ms`, `error_status` and `error_category`.

*Why does a Bash task have no `spawn_depth`?* The field (v0.3.238 or later, on `task_started`) is limited to `"local_agent"` tasks. It is `1` for a subagent the main thread spawned, `2` for that subagent's own subagent, and so on.

*Why is `parent_task_id` absent?* It requires v0.3.292 or later and gives the launching subagent's `task_id` on subagent, Bash and Monitor tasks. It is omitted for tasks launched by the main thread, by a teammate or by an agent inside a workflow, and when Claude Code has stopped tracking the parent. An unknown ID counts as no parent, since the parent may be a foreground or finished task.

*What does v0.3.292 offer for repeated runs?* It adds `run_id`. A task that runs again under the same `task_id`, such as a resumed subagent, gets a fresh one. A run's `task_started`, `task_progress`, `task_updated` and `task_notification` messages share it, along with its `SDKBackgroundTasksChangedMessage` entries and the `runId` on the origin of the user message delivering its notification.